**Capabilities unlock MCP features per request**

A capability in the Model Context Protocol (MCP), specification version `2026-07-28`, is a declaration of a supported feature, and each capability unlocks specific protocol features on a per-request basis. For servers this means that every implemented server feature must be advertised in the server's capabilities. Tool invocation is one example: it requires the server to declare tool capabilities.